Claude Cowork generates polished deliverables as the output of its tasks. These include Excel spreadsheets with working formulas, PowerPoint presentations and formatted documents. Spreadsheets and slides that Cowork produces can be edited further with Claude for Excel and PowerPoint. Cowork is available on paid Claude plans, namely Pro, Max, Ultra, Team and Enterprise.